Covered Model policies follow the model. A Covered Model is a Claude model designated by Anthropic for additional safeguards, and once the designation is made, the policies on data handling, privacy, and access take effect on every surface where that model is offered. Those surfaces include the Claude apps and Claude Platform, as well as the third-party cloud platforms Amazon Bedrock, Google Cloud Agent Platform, and Microsoft Foundry.